**Shouldn't an agent's wrap-up be as short as possible?**

*I tell Claude Fable 5 to keep its end-of-run message minimal. Teammates returning from meetings can't parse it.*

Ask for clear ahead of short. The suggested readability addendum for Claude Fable 5 treats the final message after unwatched work as a re-grounding, written for someone's first look, and not as a continuation of the working thread. Its closing paragraph sets the rules:

```text
When you write the summary at the end, drop the working shorthand. Write complete sentences. Spell out terms. Don't use arrow chains, hyphen-stacked compounds, or labels you made up earlier. When you mention files, commits, flags, or other identifiers, give each one its own plain-language clause. Open with the outcome: one sentence on what happened or what you found. Then the supporting detail. If you have to choose between short and clear, choose clear.
```

Swap your "minimal" instruction for this wording.